Overnight, with nobody at a desk, a bakery chain's agent should search sales files and look up store hours through a function in the chain's own app. The developer wants no pauses on those two harmless steps. The Claude Managed Agents permission policy for this is `always_allow`, under which a tool executes automatically. It is already the default for the prebuilt agent toolset and for custom tools, the ones an application runs itself. A custom tool is not executed by the platform; its call is delivered to the application marked `allow`, and the app runs it and returns the result. For a built-in tool, the policy can also be stated explicitly in a `configs` entry:

```json
{ "name": "grep", "permission_policy": { "type": "always_allow" } }
```

MCP toolsets differ: their default is `always_ask`.